**The error said failure, the history says otherwise**

A podcast network's release job reported a server error while updating a show-notes plugin. Looking afterwards, the developer finds a fresh entry created by the job's own key. The job's next scripted step is to upload again.

That step should be skipped. In the Plugins API on Claude Platform, the check after a failed Create a version request is to list the plugin's versions and examine those newer than the `latest_version_id` recorded before the upload. When one of them is yours, go on with it as the result of the upload. "Yours" means that `created_by` is an `api_actor` with your key's `api_key_id`, and, if several runs share the key, that `release_notes` matches what you sent.

Uploading again could store the same files twice, and a single version cannot be deleted.